**Q: How do I see my skills and switch one off? Claude Desktop, Claude for Government.**

Go to **Plugins > Skills**. Earlier versions of Claude Desktop put the same list under **Customize > Skills**, so check there if you don't find the first path.

That page lists your skills, which are the instruction sets Claude loads when a task matches them. For the ones that you created or uploaded yourself, you can turn each on or off from the page. To get rid of one of your own skills altogether, open it, and you can delete it there. The on/off and delete options described here apply to skills you created or uploaded.